# Refactoring recipe: a cache-friendly request builder in Python for the Claude API

A tutoring app on Claude Opus 5.5 assembled its requests like this:

```python
system = f"user name: {name}\ncurrent date: {today}\n{CORE}"
tools = list(plugin_tools)  # order varies between runs
```

The Claude API caches an exact prefix rendered as `tools`, `system`, `messages`, so both lines cause misses. The name and date sit near the front and invalidate everything downstream when they change, and an unstable tool order alters the very first bytes.

**Step 1: freeze the front.** Remove the interpolated values and sort the tools by name.

```python
system = [{"type": "text", "text": CORE,
           "cache_control": {"type": "ephemeral"}}]
tools = sorted(plugin_tools, key=lambda t: t["name"])
```

**Step 2: move changing facts to the tail.** Content added at turn 5 leaves turns before it cached. Claude Opus 5.5 accepts mid-conversation system messages without a beta header on supporting platforms, and the message must follow a user turn here:

```python
messages.append({"role": "user", "content": question})
messages.append({"role": "system", "content": f"current date: {today}"})
```

On a model without this feature, such as Claude Sonnet 5, write the date as text in the user message. Choose the form from the model ID and platform, not by catching an error.

**Step 3: let side calls inherit.** The app's summarization call is a fork, meaning a separate request derived from the main conversation. It reads the parent's cache only when the prefix is identical, so it copies rather than rebuilds:

```python
fork = {key: parent[key] for key in ("system", "tools", "model")}
fork["messages"] = parent["messages"] + [
    {"role": "user", "content": "Summarize this lesson."}
]
```

Any difference in those three values forfeits the parent's cache completely.